Permanent Ban is level 4, the last of the Community Impact Guidelines that set consequences in the anthropics/claude-tag-plugins Code of Conduct. It applies when someone demonstrates a pattern of violating community standards, including sustained inappropriate behavior, harassment of an individual, or aggression toward or disparagement of classes of individuals. The consequence is a permanent ban from any sort of public interaction within the community.